**I'm pretty new to this and would love to keep costs at zero while I build a Zoom meeting assistant on RTMS. What do I give up by using the free models on OpenRouter?**

The Zoom plugin's RTMS AI integration guide, part of the anthropics/knowledge-work-plugins repository, names three limitations of free models, meaning Gemma, Qwen and DeepSeek accessed via OpenRouter. They are no image support, context limits and rate limiting.

Each one shows up differently in a meeting app, according to the guide. Lacking image support, the models can't analyze screen shares. Context limits mean long transcripts may fail. Rate limiting means you may get 429 errors. The guide pairs each limitation with a workaround: use a paid model or skip image analysis, chunk transcripts and summarize incrementally, and retry with backoff while staggering requests.